**Q: I came across "MCP elicitation request" while going through the Managed Agents types for Amazon Bedrock, and the term is new to me. Who is asking whom?**

An MCP server does the asking, and the request is addressed to the person who created the session. In the beta Managed Agents API on Amazon Bedrock, that request has the type `BetaManagedAgentsBedrockMCPElicitationRequest`, which has a single variant:

```
BetaManagedAgentsBedrockMCPElicitationRequest =
  BetaManagedAgentsBedrockMCPElicitationURLRequest
```

Every elicitation request on Amazon Bedrock therefore takes the URL request form. A separate type, `BetaManagedAgentsBedrockMCPElicitationResponse`, represents an answer to an MCP server's request.